**Getting consistent, on-target output from Claude**

Misread instructions, structure or style that varies between responses, and output that misses the intended result are three problems with one shared remedy in prompting Claude: adding examples to the prompt. A reference answer in the evaluation set of the Claude Cookbook's RAG (retrieval augmented generation) guide credits examples with cutting misinterpretation, keeping structure and style consistent, and steering Claude to the desired output. The guide was published on July 2, 2024, and its recorded run used Claude 3 Haiku and Claude 3.5 Sonnet.